**Four mistaken beliefs about signing a Claude Enterprise member out everywhere**

The Admin API offers Claude Enterprise (claude.ai) organizations a beta endpoint, `POST /v1/organizations/users/{user_id}/sign_out`, which needs the `write:members` scope. It suits a lost or stolen device, a security incident, or an account investigation that precedes a decision about removal. Four assumptions about it are wrong.

*"Only our organization's sessions are affected."* The call acts on the person's whole Claude account. It ends their sign-ins on every browser and device, including sessions in other organizations and on an individual plan.

*"Once signed out, the person is locked out."* The member stays in the organization with the same seat and role, and nothing stops them from signing in again right away. Keeping someone out requires removing them or, in an organization that requires single sign-on, disabling their account in the identity provider.

*"Either blocking step finishes the job alone."* Each leaves something behind. Disabling the identity provider account stops new sign-ins, yet the person still appears in the member list. Removal with the identity provider account left active can be reversed, because automatic provisioning may add the person back when they next sign in.

*"Without an API key, nothing can be done."* An owner can use the **Sign out everywhere** action on the Members page of claude.ai organization settings (https://claude.ai/admin-settings). It terminates the same sessions, trusted devices and OAuth tokens as the endpoint and removes the same push-notification registrations. The exception is the owner's own account: owners end their own sessions from their account settings in claude.ai.